Checking the referee before blaming anything else showed that a translated test was sound, since the original C binary confirmed each of its 14 expected error positions. The fault lay in the Rust port of tinyexpr, which had two bugs, one of them letting `_` begin an identifier although `isalpha()` in C rejects that character. This error-position mismatch was the single failing test in Run 2 of the Claude Code Migration Kit, and the test was named `test_syntax`.